Tomás, a freelance web developer, is asking for help with a broken login and has written only "it's a Node app with Postgres." He wonders how exact he should be about his setup.

The content-rich debugging prompt example for Claude Code in Anthropic's guide "Scaling agentic coding across your organization" is exact. Its environment information gives the operating system (macOS Sonoma 14.2.1), Node.js v18.17.1, npm 9.8.1, the framework (Express.js v4.18.2) and the database (PostgreSQL 15.3). It then names the key dependencies with their version ranges:

- jsonwebtoken: ^9.0.2
- bcryptjs: ^2.4.3
- pg: ^8.11.3
- express-rate-limit: ^6.10.0

These values describe the guide's sample app, whose trouble began after `npm update` was run. Tomás can follow the pattern by filling in the same categories with his own versions.